**Q: Am I right that monitoring only catches problems after they show up, so agents need separate controls on what goes in and what comes out?**

Yes, Anthropic's Zero Trust for AI agents guide draws that distinction. Monitoring and response catch threats after they emerge, while prevention stops them before they start. Prevention has two sides. Input validation blocks manipulation attempts at the boundary, rejecting malicious instructions before agents process them. Output controls constrain what agents can produce, which limits data leakage and harmful actions even when attackers succeed in compromising agent behavior.